# How to download a skill version's content from the Claude API with curl

Use these steps when you want the content of one particular skill version as a zip archive. The call goes to Download Skill Version Content, a beta endpoint of the Claude API at `GET /v1/skills/{skill_id}/versions/{version}/content`.

**1. Collect the two path values.** You need a string for `skill_id`, which names the skill, and a string for `version`, which names the version whose content you want. Put them in the shell variables `SKILL_ID` and `VERSION`. The version is given by its version ID, unless you send the `skills-2025-10-02` beta header, in which case it is given by its Unix epoch timestamp.

**2. Make your API key available.** The command reads it from `ANTHROPIC_API_KEY` and sends it as a Bearer token in the `Authorization` header.

**3. Send the request to `api.anthropic.com`.**

```bash
curl https://api.anthropic.com/v1/skills/$SKILL_ID/versions/$VERSION/content \
    -H 'anthropic-version: 2026-10-21' \
    -H "Authorization: Bearer $ANTHROPIC_API_KEY"
```

**4. Treat the response as a zip file.** What comes back is an archive, so handle it as one.

**5. Add other headers only if you need them.** The endpoint lists three headers, and all three are optional:

- `anthropic-version` takes a string. The command above sets it to `2026-10-21`.
- `anthropic-beta` takes an array of AnthropicBeta values.
- `anthropic-workspace-id` takes a string.

This command is the form for the Claude API itself. Other platforms use a different host and a different way of authenticating.